Beatriz, a freelance accountant in São Paulo, uses Claude and was curious about what Anthropic had said regarding personal data that leaves Brazil for another country.

Anthropic addressed this in its Privacy Policy update effective December 17, 2024. It expanded what was then Section 12, titled Supplemental Disclosures for Residents of Brazil, to reflect its use of Standard Contractual Clauses for international data transfers outside of Brazil. Standard Contractual Clauses are abbreviated as SCCs. The number 12 belongs to that version of the policy. Effective January 12, 2026, Anthropic consolidated its regional supplemental disclosures under Section 11, so Beatriz should look under Section 11 when she reads a version of the Privacy Policy from that date.